The Claude Enterprise plan is sold through two routes, called self-serve and sales-assisted. Self-serve means purchasing the plan directly online at claude.ai/create/enterprise, with no sales involvement. Sales-assisted means working with Anthropic's Sales team, which offers advanced options and dedicated support. The features and the seat pricing are the same on both routes.